**Worked example: pairing Claude Tag in a Slack workspace that requires app approval**

Dana is a Slack workspace admin, and her workspace requires admin approval for apps. Her colleague Luis runs Claude Tag setup in the console and needs a pairing code, the code that links the Slack workspace to their Claude organization.

Dana sends `@Claude connect`. Claude answers that "This workspace's Claude app installation is out of date" and names a permission. She opens Slack's **Manage apps** page, sees that very permission listed for Claude, and assumes it is already approved. It isn't: the page shows what the Claude app requests, which can differ from what the workspace has granted. Granting happens on the consent screen.

She follows the standard fix and clicks the **reinstalls the Claude app** link in Claude's reply. Opening Claude for Slack (claude.com/claude-for-slack) and clicking **Add to Slack** would have done the same job. Slack shows **Unapproved permissions requested** instead of completing. The message comes from Slack rather than from Claude, and it can appear even though Dana approved the app once before. In a workspace like hers, it can also show as the pending status on the Claude entry under **Settings & administration** → **Manage apps** → **App requests**.

Dana approves the Claude request under **App requests**. Approving the consent screen after **Add to Slack** grants the same permissions, and neither route calls for uninstalling the app.

She then sends `@Claude connect` again. This time the reply holds a pairing code and says nothing about the installation, which confirms the approval. She forwards the code to Luis at once, since it expires after 15 minutes.